**Q: Python desktop extensions in Claude Desktop. Is allowing `pypi.org` enough?**

No. When Python-based desktop extensions are enabled in Claude Desktop on third-party (3P), the perimeter firewall must allow five hosts, and sometimes a sixth:

* `github.com`
* `objects.githubusercontent.com`
* `release-assets.githubusercontent.com`
* `pypi.org`
* `files.pythonhosted.org`
* `downloads.claude.ai`, unless `disableAutoUpdates` is `true`

The exception on the last entry concerns this feature only. Devices that use the standard installer need `downloads.claude.ai` whatever your settings are, because the VM workspace bundle and the Claude CLI binary come from it.